Sora 2 generates native audio, and the QuickDesign skill in anthropics/claude-plugins-community finds its music bed less aggressive than Seedance's. It can still layer music under a clip, though, so the skill keeps a suppression line in `sora2-i2v` prompts. Sora 2 also hallucinates subtitles, as Seedance does, and needs a second line against that:

```
No music score. No subtitles or on-screen text.
```